Finding references that might block a product, so that an attorney can review them, is freedom-to-operate (FTO) triage, which Anthropic's claude-for-legal IP Counsel Plugin runs through `/ip-legal:fto-triage [product / claim scope]`. A proposed trademark needs a different check: a knockout plus a confusion analysis. That clearance is a first pass only, with sign-off left to an attorney, and the plugin's command for it is `/ip-legal:clearance [mark]`.